**`CLAUDE_CODE_GOAL_CHECKIN_MINUTES` set to `0`**

`CLAUDE_CODE_GOAL_CHECKIN_MINUTES`, when set to `0`, switches off Claude Code's automatic retries of a `/goal` completion condition after a failed turn. The same value also disables check-ins, in which Claude Code asks Claude to review background work that has kept the goal waiting. Separately, whenever a goal is paused or waiting to retry after a failure, you can send a message at any time to start the next turn immediately.